A karaoke-venue chain keeps small helper scripts in whatever language each author liked. Its song-blurb generator fetches a secret at startup and has to hand it to the Claude client in code, and a developer porting it from Python to Go finds that the option name he copied isn't the one Go uses.

Every Claude Platform on AWS SDK client accepts an API key at creation, with a spelling that follows the language. The option is `api_key`, as in this Python example, where `key` holds the key value:

```python
from anthropic import AnthropicAWS

client = AnthropicAWS(api_key=key, aws_region="us-west-2")
```

Go calls it `APIKey`. TypeScript and PHP use `apiKey`, Java uses `.apiKey()`, C# uses `AwsClientOptions.ApiKey`, and Rust uses `Auth::ApiKey`. The key must be one made for Claude Platform on AWS, since first-party keys from the standard Claude Console don't work with this endpoint.